**Q: Once Zoom hands back my tokens, I figure the PKCE verifier in the session has done its job and can be thrown away. Is that what the Zoom plugin's example does?**

Yes. The callback example in the Zoom plugin's PKCE guide, found in Anthropic's knowledge-work-plugins repository, removes the stored `code_verifier` after a successful token exchange. The order is to read `access_token` and `refresh_token` from the response, save them, and then delete the verifier from the session. If the exchange fails, the handler responds with HTTP 500 and the text "Token exchange failed". The success path inside the `try` block reads:

```javascript
const { access_token, refresh_token } = response.data;
await saveTokens({ access_token, refresh_token });
delete req.session.pkce_verifier;
res.send('Authorization successful!');
```

The `catch` block contains:

```javascript
res.status(500).send('Token exchange failed');
```